Tracing a company's cash from net income through to its ending balance takes a fixed list of lines. Depreciation and amortization, stock-based compensation and movements in receivables, inventory and payables lead to cash from operations. CapEx and acquisitions make up investing, while debt issuance or repayment, equity and dividends make up financing. Net change in cash and the beginning and ending balances complete the list, which defines the "Historical Cash Flow" sheet in Task 2 of the initiating-coverage skill in anthropics/financial-services.